`auto_raise.reverts_to.inherited` is one of two variants describing how an automatic raise is reverted on the `anthropic_beta_spend_limit` resource of the Anthropic Terraform provider (public beta). An automatic raise can exist only on a Claude Enterprise member's per-user limit. The nested schema of `inherited` lists no attributes of its own. Its sibling variant, `auto_raise.reverts_to.amount`, differs on this point, since it carries the per-user amount that the member had before the raise.